`browser_toolset_20260801`, the beta browser toolset in the Anthropic TypeScript SDK, declares these member tools: `navigate`, `list_tabs`, `new_tab`, `switch_tab`, `close_tab`, `read_page`, `get_page_text`, `read_console`, `read_network`, `find`, `form_input`, `file_upload`, `scroll_to`, `screenshot`, `zoom`, `left_click`, `right_click`, `middle_click`, `double_click`, `triple_click`, `hover`, `left_click_drag`, `left_mouse_down`, `left_mouse_up`, `mouse_move`, `scroll`, `type`, `key`, `hold_key`, `wait` and `javascript_exec`. A developer's driver overrides those its backend supports.